Rafael, a freelance developer building a museum's ticketing site, is adjusting a pop-up so that visitors can move through it with the Tab key. He has not asked for an audit or for setup help. He wonders whether anything in his accessibility add-on applies to ordinary work like this.

In Deque's Axe Accessibility plugin from the Claude marketplace, the `mcp-usage` skill covers it. The other three skills respond to particular requests, while this one is meant to be used whenever two conditions hold. First, the Axe MCP Server tools, `analyze` and `remediate`, must be available. Second, the task must involve a topic such as accessibility, a11y (shorthand for accessibility), WCAG conformance, keyboard navigation or modal dialogs. Rafael's task touches both keyboard navigation and a modal dialog, so with the server's tools available, `mcp-usage` is the skill that applies.